An art supply store's developer is wiring a text box to a Claude support bot in Python with Streamlit. The wish list is short: show the shopper's question immediately, signal that work is happening, then show the answer.

Anthropic's customer support agent guide handles each new message like this, where `chatbot` is an instance of its `ChatBot` class that calls the Claude API:

```python
if user_msg := st.chat_input("Type your message here..."):
    st.chat_message("user").markdown(user_msg)

    with st.chat_message("assistant"):
        with st.spinner("Eva is thinking..."):
            response_placeholder = st.empty()
            full_response = chatbot.process_user_input(user_msg)
            response_placeholder.markdown(full_response)
```

The input is captured as `user_msg` and echoed first. Inside the assistant message and the spinner, `st.empty()` creates a placeholder, `process_user_input` returns the full reply, and the placeholder displays it as Markdown. Eva is the example assistant's name, so the store would substitute its own spinner text.